**Q: I'm new here and was asked to build a report of how much each person in our Claude for Government organization uses Claude and roughly what it costs. Is there an API for that?**

Use the Analytics API. Claude for Government release 2026.11.10.2 added it in beta. It returns an organization's usage and estimated cost down to each member, with names and email addresses, so your report can identify people directly. The cost figures are estimates. The Analytics API is off until an owner or tenant administrator turns on the **Analytics API** setting under Config > Admin Console. If you don't hold one of those roles, ask someone who does to turn it on before you start building.